**I want a realistic test fixture for being throttled by the Compliance API. What comes back, exactly?**

More than 600 requests to `/v1/compliance/*` in a 1-minute window produces HTTP 429 with `error.type` set to `rate_limit_error`. An example:

```http
HTTP/1.1 429 Too Many Requests
date: Tue, 21 Apr 2026 14:38:02 GMT
retry-after: 25
anthropic-ratelimit-requests-limit: 600
anthropic-ratelimit-requests-remaining: 0
anthropic-ratelimit-requests-reset: 2026-04-21T14:38:25Z
```

```json
{
  "error": {
    "type": "rate_limit_error",
    "message": "Compliance API rate limit of 600 requests per minute per parent organization has been exceeded. Retry after the time indicated by the retry-after header. Quote the request-id response header when contacting Anthropic support."
  }
}
```

The `25` is a sample value, so have your code read the header. Assert on the status code and `error.type`, because message text might be reworded over time. Log the `request-id` response header too, since the message asks you to quote it to Anthropic support.